A recipe-planning app stores chats in a database, and the reloaded history never looks quite like the original: keys are reordered, trailing spaces are trimmed, and a quantity of `1.0` returns as `1`. The developer considers storing raw bytes to protect Claude's earlier reasoning.

These particular differences are harmless. The Claude API's preserved-thinking prefix check, which verifies that the conversation before a replayed thinking block is unchanged, ignores:

- string content versus a single text block of the same text
- leading or trailing whitespace of a text block
- whitespace-only text blocks
- JSON key order
- `1` versus `1.0`

If the app's storage changes only these things, its replayed thinking blocks pass. A diff of stored and sent requests will still highlight them, so the developer should filter them out when hunting for real edits.